**Values that must agree between AWS and the Claude Console in STS federation**

Workload Identity Federation lets an AWS workload trade an STS-issued token for Claude API access. Two of the values that appear on both sides of the setup are the issuer URL and the audience.

**The issuer URL starts in AWS.** Outbound web identity federation, an account-wide flag that is off by default, has to be enabled first. Until then, `GetWebIdentityToken` calls end in `OutboundWebIdentityFederationDisabledException`. The flag lives under **IAM > Account settings**, and after it is on, the **Get Token Issuer URL** field there shows the account's own URL. Python with boto3 handles both steps:

```python
import boto3

boto3.client('iam').enable_outbound_web_identity_federation()
print(boto3.client('iam').get_outbound_web_identity_federation_info())
```

The URL becomes the `issuer_url` of the Claude federation issuer. It serves a public JWKS endpoint, so the issuer uses discovery mode:

```json
{"name": "aws-sts", "issuer_url": "https://<uuid>.tokens.sts.global.api.aws", "jwks": {"type": "discovery"}}
```

**The audience starts in the workload's code.** The workload names it when requesting a token. The STS client below is pinned to a region because `GetWebIdentityToken` is available only on regional STS endpoints.

```python
sts = boto3.client("sts", region_name="us-east-1")
resp = sts.get_web_identity_token(
    Audience=["https://api.anthropic.com"],
    SigningAlgorithm="RS256",
    DurationSeconds=300,
)
```

The federation rule, which maps tokens to an Anthropic service account, matches the same value with `"audience": "https://api.anthropic.com"` in its `match` object.